**Q: How many connectors does Claude have?**

As of July 28, 2026, Claude listed over 950 MCP servers in its connectors directory, according to Anthropic. An MCP server is a server built on the Model Context Protocol (MCP), the protocol for connecting AI agents to applications. Anthropic also said that the servers in the directory were used by millions of people every day. Both figures come from Anthropic's announcement of the MCP 2026-07-28 spec release, titled "Bringing MCP 2026-07-28 to Claude," and they describe the directory as it stood on that date.